**Writing an example for the Anthropic Python SDK**

A contributor adding an example to the anthropic-sdk-python repository writes a script that can actually be run against a real backend. Debug prints and workarounds are removed, and only the SDK's public API is used. Configuration comes from the environment, and any model ID in the script is a current one. The finished script lives under `examples/`.